# How to draft a report spec from an owner's request

The report-builder skill in Anthropic's Small Business plugin (GitHub repository anthropics/knowledge-work-plugins) captures each report in a structure called a report spec. These steps follow its format and rules.

1. **Check that the request has one purpose.** The skill's rule is "One report, one purpose." An owner who describes eight unrelated metrics probably needs two reports, and the skill tells Claude to suggest the split rather than build one unreadable pack.

2. **Name the report.** Report name should be short and recognizable to the owner.

3. **Set the timing.** Pick a Cadence from one-off, weekly, monthly or quarterly, then state the Period, which is the window each run covers.

4. **Choose Comparison and Grouping.** Comparison is prior period, same period last year, target or none. Grouping is a dimension or none.

5. **Separate what the request states from what needs a question.** In the skill's sample weekly spec, an owner asks for sales by location versus last year, AR (accounts receivable) aging and labor percent. The sentence itself supplies the metric, grouping and comparison. Only two things need a clarifying question: what labor is divided by, and how AR aging is grouped.

6. **Write each formula in full under Metrics.** A label such as "labor percent" means nothing alone, whereas "payroll expense divided by net revenue" can be checked.

7. **Finish with Sources and Notes.** Sources names the connectors used, or "uploaded file". Notes records anything the owner clarified.